**Migration diary: a PHP help desk tool leaves Claude Haiku 4.5 for Claude Sonnet 5.6**

*Monday.* I went through the beta headers on our Messages API calls. `context-1m-2025-08-07` came out because Claude Sonnet 5.6 doesn't need it. `interleaved-thinking-2025-05-14` came out too, since adaptive thinking on this model runs between tool calls automatically. Both removals also apply to code from Claude Sonnet 4.5 or Claude Sonnet 4. A service from Claude Sonnet 4 should drop `output-128k-2025-02-19` and `token-efficient-tools-2025-02-19` as well.

*Tuesday.* Effort was next. PHP spells the setting `outputConfig.effort`. It has five levels, and the default on Claude Sonnet 5.6 is `medium`, the usual place to begin. Our ticket tagger ran without thinking, so it starts at `low`. I put `max` at the end of the test list, because it can burn many more tokens for no better result, or hit `maxTokens` and return no text.

*Wednesday.* A teammate wanted to copy the level from a service on another model. We decided against it, because a given level might not yield the same amount of thinking on Claude Sonnet 5.6. We'll compare quality and cost across several levels on real tickets. For threads that get harder midway, per-message effort can change the level, and it is in beta on supported platforms.

*Thursday.* The prompts got a review, since instructions written for another model can behave differently on this one. The resolution plan prompt now asks for a timeline and says that a support technician does the work. Time estimates from Claude Sonnet 5.6 usually assume that the model performs the task itself.